For unattended agent work on Claude Platform, the Batch API is the largest free saving after prompt caching. "Free" here means that the lever cuts spend without touching quality. Typical candidates are evaluation runs, backfills, and scheduled jobs, for example an issue-triage agent that runs on a recurring basis. These jobs get 50% off every token, with results delivered within 24 hours.